Failed magic link attempts in a Claude Enterprise organization can be found through the `is_successful` value in the audit log's event info. It appears beside `email_address` on the request event, `user_requested_magic_link`, and on the verification event, `user_attempted_magic_link_verification`. Whether a phone code went by SMS or Call is shown in `channel`, which accompanies `phone_number` on two other events: `user_sent_phone_code` for sending the code and `user_verified_phone_code` for verifying with it.